A developer at a digital signage firm has a frame ready in memory as three planes, brightness (Y) and color (U and V), and needs the exact call that delivers it to a Zoom session, plus a way to tell whether it failed.

The "Send Raw Video" example in the Zoom plugin of Anthropic's knowledge-work-plugins repository uses `sendVideoFrame` on the stored `IZoomVideoSDKVideoSender`. It passes the three buffers, the width, the height, the Y plane size and a rotation of 0. The Zoom Video SDK returns a `ZoomVideoSDKErrors` value, which the example compares with `ZoomVideoSDKErrors_Success`:

```cpp
ZoomVideoSDKErrors err = m_sender->sendVideoFrame(
    yBuffer, uBuffer, vBuffer,
    m_width, m_height, ySize,
    0  // rotation
);

if (err != ZoomVideoSDKErrors_Success) {
    std::cout << "sendVideoFrame error: " << err << std::endl;
}
```

Any other result is printed as an error.